Keeping a vaulted API key away from unauthorized hosts in Claude Managed Agents comes down to listing the hosts that may receive it. The real secret then replaces the sandbox's placeholder only on requests to those hosts. On an `environment_variable` vault credential, that list is `allowed_hosts` under `networking` with type `limited`, which is the strongly recommended choice. A developer who cannot name the domains ahead of time can fall back to `{"type": "unrestricted"}`.

```json
"networking": {
  "type": "limited",
  "allowed_hosts": ["api.notion.com"]
}
```